**Q: I assumed `next` in a Claude Code mod hook jumps straight to Claude Code's built-in handling and gives nothing back. Is that right?**

Both parts are off. In a mod (a Claude Code plugin whose JavaScript or TypeScript hooks handle events), `next` is the third argument every hook receives. Calling it passes the event first to the other mods and then to Claude Code's own behavior, and it returns the result. That is why a hook that only watches an event ends with `return next(e)`:

```javascript
on('session.start', async ($, e, next) => {
  return next(e)
})
```

Here `e` is the event's input, and the session starts as usual. You can also hand `next` a modified copy of `e` to change what gets passed along, or skip `next` and return a result of your own. Use Claude Code v2.1.287 or later for mods.